**Resumable Messages plus advisor: how to continue a paused response?**

Use the response's resumption token. When a Claude API request includes the advisor tool and also enables Resumable Messages, a response ending in `stop_reason: "pause_turn"` is continued with that token. A continuation request that has Resumable Messages enabled but carries no token can return a 400 error.

Both features are in beta, and the advisor tool uses the header `advisor-tool-2026-03-01`. The ordinary advisor resume, which appends the paused assistant message unchanged and resends it with the same tool, involves no token.

One side effect concerns cost. Resuming with a token makes the advisor's `max_uses` cap apply to each request and not to the whole turn, so the turn can make more than `max_uses` advisor calls.